On Monday the dashboard for a bookstore's shopping agent showed an overall eval score one point lower than on Friday, and Callum, the product manager, asked whether to roll back. The commerce-evals skill in the commerce-builder plugin (anthropics/commerce-agents) says that number does not answer him. Its instruction reads: "Diff failure sets; a topline moving a point between live runs is noise."

The topline is the single overall score of a run, and a failure set is the collection of cases that failed in it. Callum's engineers take Friday's failed cases and Monday's failed cases and compare them to find which ones differ. If a case fails after a change, the skill gives two possible explanations, a broken behavior or a stale case, and the team works out which one applies to that case.